**Troubleshooting: the fallback credit retry cost more than expected**

Fallback credit (beta on the Claude API, header `fallback-credit-2026-07-01`) lets a retry on a fallback model redeem a token from a refusal, which credits what the first model had read from its prompt cache. Three situations leave the bill higher than a developer expects.

*Symptom: the retry succeeded, yet the cache was billed as a write.* Look at `usage.fallback_credit.status` in the response.

| Status | Meaning | Next step |
|---|---|---|
| `not_applied` | A check failed, and `reason` names it | Correct the retry; it can often still redeem within 5 minutes |
| `redeemed` | The credit applied | Expect it to cover only the part that the first model read from its cache |

A `redeemed` status alongside a cache write is therefore no contradiction, since the credit stops at the portion that was read.

*Symptom: there was no token to send.* Retry without one. A `null` token usually means that the refused request got no cache read. If the field doesn't appear at all, the fix is to put the beta header on the original request.

*Symptom: the corrected retry came too late.* The API answers with a 400 `invalid_request_error`:

```text
fallback_credit_token: has expired; retry without it
```

More than 5 minutes have gone by. Remove the token and send the request again, accepting that this retry gets no credit.